**Our company already has a commitment with Anthropic. A colleague told me we can put part of it toward Claude-based tools from other vendors, not only Anthropic's own products. Is she right?**

She is right, and the Claude Marketplace is how that works. The Claude Marketplace features Claude-powered tools for enterprise customers. An organization can use some of its existing Anthropic commitment to purchase these solutions, which come from companies that are themselves Anthropic customers. Anthropic's wording is "some of" the commitment, so it refers to a portion rather than the whole amount. Anthropic gives two purposes for the arrangement: simplifying procurement and consolidating AI spend. Organizations that want to purchase this way use the "Request to buy" option, which is separate from the waitlist for companies that want to sell.